Debugging the Claude login for a tabletop miniatures shop, a developer pauses at a breakpoint for ten minutes, resumes, and the exchange fails. Replaying an earlier successful callback URL fails too.

Both results follow from how Sign in with Claude (in beta, so details can change) treats the `code` on the callback: it is single-use and expires after 5 minutes.

As soon as the `state`, `iss` and `error` checks pass and a `code` is present, the back end posts to `https://auth.claude.com/v1/oauth/token`. It sends the code, the PKCE (Proof Key for Code Exchange) code verifier stored when the sign-in began, and its client assertion, a short-lived JWT from the app's identity provider. A public client has no assertion, and an app with a client secret sends `client_secret` instead.

The ID token arrives in that response, directly to the back end, and never passes through the browser. Each new debugging run needs a fresh sign-in.